**My Inference hooks server rejects large request bodies. Does that rule out "Send file content"?**

Not necessarily. Turn the switch on only if your AI security server needs the file's bytes, and meet one of two conditions: the server accepts request bodies up to 64 MiB, or you lower **Largest file size (MB)** so that file frames fit.

**Send file content** adds the whole file to file frames, the verdict requests for uploads, where the upload route can send it. Expect that the whole file can include parts that the app doesn't show. The switch is off by default, and you can turn it on only while **Check files** is on. File checks are a beta part of Inference hooks, which are for Claude Enterprise organizations.